Before letting staff link the company card system to an AI assistant, an IT administrator at a publishing house asks two things. Could a junior editor see data beyond their role? Could records be altered without anyone agreeing? The system is Pliant, a corporate card and spend management platform, and the security statement in its Claude marketplace listing addresses both. On visibility it says, "Claude only accesses data permitted by your Pliant role." By that account, the junior editor's Pliant role sets the boundary for what Claude reaches through the Pliant connector. On alterations it says that changes require the user's approval. The administrator can note these two claims as the listing's own description of the connector: access bounded by role, and changes subject to approval.